An architecture practice invites freelance collaborators by email to edit its Claude artifacts. Rafael, the office manager, wants to credit outside contributors in project reports and has been comparing names against the staff directory by hand.

The Compliance API activity feed (GET `/v1/compliance/activities`) flags this directly. On a `claude_artifact_published` activity, `actor_outside_organization` is true when the person who published belongs to a different organization than the artifact's owner organization. Someone invited by email who accepted editor access is one such case.

Older events lack the field, and its absence should be treated as false. The value may also be null, so this Python check compares against `True`:

```python
external = [a for a in response["data"]
            if a.get("type") == "claude_artifact_published"
            and a.get("actor_outside_organization") is True]
```

Here `response` is the parsed JSON of one page of the feed.